A simulation modeler is reviewing a trial forecast and wants to see which inputs a written summary hands to the numerical model, along with how solid each one is. Hunting through paragraphs for them would be slow.

The Clinical Trial Forecast skill in Anthropic's anthropics/life-sciences repository builds a Monte Carlo simulation, and its integrator prompt provides a fixed place for such inputs. That prompt directs the agent that maintains the synthesis, a cited summary, for one report section. Where the section feeds a quantitative model, the synthesis is to end with a table titled "Quantities for the model". Its columns are quantity, best estimate, plausible range, basis/citations and confidence.

The modeler can read across a row to see a value, the range around it, the evidence behind it and how much confidence it carries. The instruction is conditional and applies only to sections that feed a model.